Dmitri builds software for logistics firms and keeps hearing similar complaints from peers who use the Model Context Protocol (MCP). Nobody has a solution in mind yet. They want a recognized place to collect use cases and describe the problem, and so far they have made do with an email thread.

An MCP interest group suits that goal, since its purpose is to identify and discuss a problem. To start one, Dmitri joins the MCP Discord at discord.gg/modelcontextprotocol and fills out the creation template in the `#wg-ig-group-creation` channel. A Core Maintainer of the project reviews the proposal. Submitting the template is not enough by itself: the interest group and its Facilitators, the people who lead it, need the same sponsorship that a working group and its Leads need.